**I'm writing a wrapper around Managed Agents sessions in the Claude API. Which fields can go in the body when I update one?**

Update Session, the beta Managed Agents endpoint at `POST /v1/sessions/{session_id}`, defines five body parameters, all optional:

- `agent`, for changing the agent's tools and MCP servers
- `budget`, the enforced spend ceiling
- `metadata`, a patch of string values
- `title`, the human-readable name
- `vault_ids`, the vault IDs to attach

Watch out for the last one. Although `vault_ids` is part of the request schema, it isn't supported yet, and any request that includes it gets rejected. In practice your wrapper should expose the other four and keep `vault_ids` out of the payload.